**Q: @mentioned my agent in Linear, no "Thinking…", nothing at all. It's the Claude Managed Agents bridge quickstart. Where do I look?**

When "Thinking…" never appears, the Linear webhook isn't reaching the bridge. The setup guide for the Linear × Claude Managed Agents bridge in anthropics/claude-quickstarts names two things to check: the webhook URL in your Linear OAuth app, which should be your public URL followed by `/linear-webhook`, and whether the ngrok tunnel is up.

Also read the bridge's log. A line like this points to a workspace problem:

```
ignored event from org …
```

It means either that a different Linear workspace installed the app first, or that the workspace sending the event isn't listed in `LINEAR_ALLOWED_ORG_IDS`.